**Our customers want their cloud-hosted production agents to reach our system. What does Anthropic suggest we build?**

An MCP (Model Context Protocol) server, and a carefully designed one. Anthropic's April 22, 2026 post "Building agents that reach production systems with MCP" says that when the goal is to have production agents in the cloud reach your system, you should build an MCP server and make it excellent using the patterns it describes. Those include running the server remotely, grouping tools around intent and leaning on standardized auth. Anthropic adds that every integration built on MCP strengthens the ecosystem, leaving teams fewer edge cases to solve alone and fewer bespoke integrations to maintain.